**Is `inline_agents` a single global switch in the Managed Agents `multiagent` block? I planned to set it once at the top level.**

It is set per mechanism. A `multiagent_20261001` config in Claude Managed Agents (beta) has two separately configured keys: `subagents` for delegated threads and `workflows` for workflow runs, which handle work with many pieces. Each key has `"type": "enabled"`, its own `predefined_agents` list and its own `inline_agents` setting.

```python
multiagent={"type": "multiagent_20261001",
            "subagents": {"type": "enabled",
                          "predefined_agents": [worker.id, {"type": "self"}],
                          "inline_agents": {"type": "disabled"}},
            "workflows": {"type": "enabled",
                          "predefined_agents": [worker.id],
                          "inline_agents": {"type": "disabled"}}}
```

In this Python example, `worker` is a low-cost research agent created earlier. Because the agent lists are also separate, its ID appears under both keys, which sends reading to the cheaper worker in threads and in runs.